The computer toolset (`computer_toolset_20260801`) in the Anthropic TypeScript SDK's beta helpers comes with a rule about data taken from the desktop: treat the screen as untrusted. That covers screen contents, window titles and clipboard text. None of them should be executed, stored as trusted or forwarded without being checked first. The rule sits alongside isolating the desktop and gating consequential actions with the `confirm` callback, and it applies before you run a driver on anything beyond a throwaway machine.